# Troubleshooting: a Console Admin API key can't manage OpenTelemetry destinations

**Symptom.** In a Claude Console organization, an admin has turned on **Allow API keys to perform sensitive actions**, the setting that lets API keys send Admin API requests that change access, weaken protections, or move data. A script using a Console Admin API key can now invite members, yet it still can't create an OpenTelemetry destination with this request:

```
POST https://api.anthropic.com/v1/organizations/telemetry_destinations
```

**Cause.** The setting doesn't unlock everything for this key type. A Console Admin API key belongs to neither a user nor a service account, and for that reason some sensitive actions remain closed to it. Adding, changing, or deleting an OpenTelemetry destination is among them, and so is changing which workspaces a destination covers.

**Related requests with the same limit.** Two other groups stay unavailable to a Console Admin API key while the setting is on:

- Setting a workspace's External Storage or human review, which is done by sending `inference_data_privacy` to `POST /v1/organizations/workspaces` or `POST /v1/organizations/workspaces/{workspace_id}`.
- The `data_controls` requests, which set encryption keys or buckets for Claude Models on Google Cloud (Google managed).

**Fix.** Send an access token instead. If `ANTHROPIC_API_KEY` is also set, unset it, because the SDK and the `ant` CLI send the key when both are present. When the tool accepts nothing but an API key, replace the Console Admin API key with a personal key or a service account key that is scoped to the organization.